**How many event tools does the Webull plugin for Claude list, and what exactly are they called?**

Webull's listing in the Claude marketplace shows eight tools whose names begin with `get_event_`:

- `get_event_bars`
- `get_event_categories`
- `get_event_depth`
- `get_event_events`
- `get_event_instruments`
- `get_event_series`
- `get_event_snapshot`
- `get_event_tick`

The doubled word in `get_event_events` is how the name appears on the listing. Several endings recur elsewhere in the plugin: bars and instruments also appear among the crypto and futures tools, snapshot appears in `get_crypto_snapshot`, and depth appears in `get_futures_depth`. The plugin connects a Webull account to Claude so that markets can be explored through conversation.